Where fast mode is requested decides whether an unsupported fallback model causes an error on the Claude API. Put `speed: "fast"` directly on the `fallbacks` entry of a model without fast mode, and the API answers with a 400 error. Put it on the request, and that model simply runs at standard speed, whether the beta is `server-side-fallback-2026-06-01` or `server-side-fallback-2026-07-01`. Responses in the server-side fallback beta don't disclose what an attempt's settings resolved to, with one exception, which is `usage.speed`.